The plugin loader depends on certain structural invariants holding in each Claude for Legal plugin, so contributors are asked to check those invariants as part of their workflow. Anthropic's anthropics/claude-for-legal repository supplies two scripts for the job, which its `CONTRIBUTING.md` calls the validators:

```
scripts/validate.py
scripts/lint-tool-scope.py
```